**Q: How do I get complete API responses out of Claude Code telemetry, with no size cut?**

Use file mode by pointing `OTEL_LOG_RAW_API_BODIES` at a directory, in the form `OTEL_LOG_RAW_API_BODIES=file:<dir>`. The `claude_code.api_response_body` OpenTelemetry event then has no inline `body` attribute. It carries `body_ref`, the absolute path to a file named `<dir>/<request_id>.response.json` that holds the untruncated body.

Watch the units if you compare sizes. The `body_length` attribute always reports the untruncated length, but it counts UTF-8 bytes in file mode and UTF-16 code units in inline mode (`OTEL_LOG_RAW_API_BODIES=1`). A `body_length` from one mode therefore isn't measured the same way as a `body_length` from the other.